Rafael maintains an open-source mapping library with several automated jobs. He would like to keep Claude's configuration in one JSON file and point each job at it.

The `settings` input of the Claude Code Base Action, a GitHub Action for running Claude Code in workflows, accepts either an inline JSON string or a path to a settings JSON file. Rafael gives the path:

```yaml
- name: Run Claude Code with settings file
  uses: anthropics/claude-code-base-action@beta
  with:
    prompt: "Your prompt here"
    settings: "path/to/settings.json"
    anthropic_api_key: ${{ secrets.ANTHROPIC_API_KEY }}
```

All Claude Code settings options are supported, including these:

- `model` overrides the default model.
- `env` sets environment variables for the session.
- `permissions` sets tool usage permissions.
- `hooks` defines pre/post tool execution hooks.
- `includeCoAuthoredBy` includes co-authored-by in git commits.

The action always sets `enableAllProjectMcpServers` to `true`.